A running coach has written a free training plan and wants every follower who asks for it to receive the download. He asks what actually happens after somebody replies to his post with the word he told them to use.

Chatamatic, a plugin on the Claude marketplace, handles this through what it calls a comment-to-DM campaign, where DM means direct message. Its listing describes a trigger and a response. The trigger is a person commenting or messaging a keyword. The response is that Chatamatic sends that person the campaign owner's link, freebie or lead magnet, a lead magnet being a free item offered to attract prospective customers.

For the coach, the training plan is the freebie and his chosen word is the keyword. When a follower comments or messages that keyword, Chatamatic does the sending, so he does not deliver the plan by hand each time.